**Q: Zoom Video SDK, Linux: where do I get a frame's size and orientation? Is there ref counting?**

Both come from `YUVRawDataI420`, the class that carries raw I420 video. According to the Linux API reference in the Zoom plugin for Claude (`anthropics/knowledge-work-plugins`), `GetStreamWidth()` and `GetStreamHeight()` give the dimensions, and `GetRotation()` returns 0, 90, 180 or 270. The remaining metadata methods are `GetSourceID()`, `GetTimeStamp()` and `IsLimitedI420()`. Reference counting uses three methods: `CanAddRef()` and `AddRef()` each return a `bool`, while `Release()` returns an `int`.

```cpp
virtual unsigned int GetStreamWidth() = 0;
virtual unsigned int GetStreamHeight() = 0;
virtual unsigned int GetRotation() = 0;  // 0, 90, 180, 270
virtual unsigned long long GetSourceID() = 0;
virtual unsigned long long GetTimeStamp() = 0;
virtual bool IsLimitedI420() = 0;

// Reference counting
virtual bool CanAddRef() = 0;
virtual bool AddRef() = 0;
virtual int Release() = 0;
```